**Which pieces hold the words**

Lukas volunteers as the web person for an amateur astronomy club. He got Claude's answers arriving in pieces, sent every piece to the page, and now members see technical clutter around the explanation of Saturn's rings.

In a Claude API stream, the response comes as a series of events of six types, and only one type holds the words. ContentBlockDelta events carry the chunks of actual generated text, so theirs is the content to display to users. The other five (MessageStart, ContentBlockStart, ContentBlockStop, MessageDelta and MessageStop) mark where messages and content blocks start and finish.

Lukas has two fixes in the Claude Python SDK. He can keep `client.messages.create` with `stream=True` and display only the content of the ContentBlockDelta events. He can also switch to `client.messages.stream` and loop over `stream.text_stream`, which extracts just the text for him.